Archiving a federation rule stops Workload Identity Federation exchanges that still reference it, but the response does not say the rule was archived. Anthropic returns a single `401 authentication_error`, identical to the one for a nonexistent rule or a JWT not authorized for the rule, so that callers cannot enumerate rules. Open the Claude Console, check that the rule is not archived, and confirm that its ID is the one sent as `federation_rule_id`.